**I drafted a JSON body with a `model` key for a cURL call to Claude Opus 5.6 on Amazon Bedrock. A reviewer said that's the wrong place. Is it?**

Your reviewer has a point. On the `bedrock-runtime` endpoint, the model's inference profile ID goes in the URL path, just before `/invoke`:

```text
https://bedrock-runtime.us-west-2.amazonaws.com/model/global.anthropic.claude-opus-5-6/invoke
```

The JSON body holds the API version together with `max_tokens` and `messages`:

```json
{
  "anthropic_version": "bedrock-2023-05-31",
  "max_tokens": 1024,
  "messages": [{"role": "user", "content": "Hello, world"}]
}
```

Send it with the header `content-type: application/json`, and sign the request with your AWS credentials through cURL's `--aws-sigv4` option. Because Claude Opus 5.6 is a Covered Model, confirm that your account meets its data retention requirement before you send the request.